`read_call_count` and `write_call_count` are fields in the connector usage data of the Claude Enterprise Analytics API. For organizations that run Cowork sessions in the cloud, meaning in Anthropic-managed environments, both can fall on December 14, 2026. The reason is that some calls move to `unclassified_call_count`. Totals from before that date should not be compared with totals from after it.